**Q: Roughly what does one run of the daily-brief agent cost?**

The authors of the daily-brief Managed Agents quickstart (anthropics/claude-quickstarts) report figures from their own tests. On a busy day, meaning two channels and two repositories with around 140 messages and 25 pull requests between them, a run cost about $1.50 on Claude Opus 5 and about $1.00 on Claude Sonnet 5. A run that found every channel and repository unreadable cost $0.15 to $0.30. Those tests were run before the default model moved to Claude Sonnet 5.5, so the README tells users to check their own costs. `scripts/run.sh` prints the cost of each run.